**Something odd happened. I deleted the first agent from my `predefined_agents` list, and the second one, which I never touched, jumped to a newer version. Why?**

Most likely that second entry has only an `id`:

```hcl
{ agent = { id = anthropic_beta_agent.writer.id } }
```

In the Anthropic Terraform provider, such an entry takes the agent's latest version at two moments: when you first apply it, and whenever its position in the list changes. Removing the entry above it moved it up, so it picked up the newest version. Adding an entry above it has the same effect. Between those moments it holds its version, even when the agent publishes new ones. For predictable results in either the `subagents` or `workflows` list, set `version` to a literal to pin it, or to `anthropic_beta_agent.writer.version` to track the agent.